The recipe assistant that Kofi built on the Claude API deliberates at length over simple substitution questions. He wants it to spend less on each answer and wonders whether turning it down would also make the words appear faster on screen.

The setting he needs is effort, sent as `output_config.effort`. Effort sets how thorough the model is, meaning how many tokens it spends on thinking, text and tool calls. With adaptive thinking, the model itself decides how much to think, and effort steers that decision.

Lower effort trades some capability for fewer tokens and fewer calls. That shortens time to last token (TTLT), how long the entire response takes. It leaves output tokens per second about where it was, so the text will not stream at a higher rate; there is simply less to generate. Since some capability is given up, Kofi should check accuracy on his own eval after lowering it.